While testing his team's MCP server, Ravi copies the encrypted progress string from a teammate's half-finished tool call, attaches it to a request from his own signed-in account, and the server continues with the teammate's GitHub login.

Model Context Protocol proposal SEP-2322 (Multi Round-Trip Requests, created 2026-02-03) warns of exactly this: a replay or hijacking attack, in which an authenticated attacker resends `requestState` that was originally sent to a different user. `requestState` is the string a server returns with an incomplete response so that the client can carry progress to the retry.

If the state contains any data specific to the original user, two requirements apply. The server MUST use some mechanism to cryptographically bind that data to the original user. It also MUST verify that the `requestState` sent by the client is associated with the currently authenticated user. With both in place, Ravi's copied string would fail verification.